# How to Complete a First Run of `/start` in the Productivity Plugin

These steps describe a user's part in a fresh setup with the `start` skill of Anthropic's productivity plugin (anthropics/knowledge-work-plugins). A fresh setup is one in which the memory files `CLAUDE.md` and `memory/` do not exist yet.

1. **Open the dashboard yourself.** Claude is instructed not to run `open` or `xdg-open`, because in Cowork, Anthropic's agentic desktop application, the agent runs in a VM and shell open commands won't reach your browser. Claude tells you that `dashboard.html` is ready, and you open it from your file browser.

2. **Say where your todos live.** The skill calls your actual task list the best source of workplace language, on the reasoning "Real tasks = real shorthand." You can name a local file such as TASKS.md or todo.txt, an app such as Asana, Linear, Jira, Notion or Todoist, or a notes file.

3. **Answer the decoding questions.** Claude goes through each task looking for names that might be nicknames, acronyms or abbreviations, project references or codenames, and internal terms or jargon. It asks you about them task by task and skips any term it has already decoded.

4. **Read the closing report.** After an optional scan of messages, emails and documents and the writing of the memory files, Claude fills in this summary:

```
Productivity system ready:
- Tasks: TASKS.md (X items)
- Memory: X people, X terms, X projects
- Dashboard: open in browser
```

Each X is replaced with a count from your setup.